**Code review: a policy for a new Claude apps gateway deployment**

This change to `gateway.yaml` pushes Claude Code settings to every authenticated developer:

```yaml
managed:
  policies:
    - match: {}
      settings:
        env:
          CLAUDE_CODE_AUTO_COMPACT_WINDOW: "200000"
          OTEL_EXPORTER_OTLP_ENDPOINT: "https://otel.example.com"
        hooks:
          PostToolUse:
            - matcher: "Edit|Write"
              hooks:
                - { type: command, command: /usr/local/bin/audit-edit.sh }
```

**On `settings:`** The gateway accepts this spelling as an alias, because it is what the `cli` key was called in earlier releases. A new deployment should use `code`. That key requires Claude Code v2.1.296 or later on the gateway server, and a file that has both `code` and `cli` or `settings` stops the gateway at boot, so rename every block in one edit.

**On `CLAUDE_CODE_AUTO_COMPACT_WINDOW`:** Terminal sessions will compact at the 200K boundary. Developers see no security approval dialog for this variable. Confirm that you want it everywhere, since it applies to every model, including IDs ending in `[1m]`.

**On `OTEL_EXPORTER_OTLP_ENDPOINT`:** This variable is treated differently. Claude Code applies items such as numeric limits and model selection settings without asking, but a non-empty value for this endpoint always needs the developer's approval, as does a non-empty proxy or base-URL value. The dialog will name the variable.

**On `hooks` under `match: {}`:** A new hook in a policy this broad, like any env var that triggers the dialog, puts the dialog in front of every matching developer in their interactive sessions. Running interactive sessions show it at the next hourly poll, and other developers see it at their next interactive startup.